A call to the Snowflake SQL API v2 that has no user agent will be rejected, so each request has to identify its client with `User-Agent: <name>/<version>`. Three more headers are required on every call: `Authorization: Bearer ${SNOWFLAKE_TOKEN}` for the token, plus `Content-Type: application/json` and `Accept: application/json`. This requirement is stated in `references/api.md` of the snowflake-api skill, which ships in Anthropic's claude-tag-plugins repository for @claude.